The `id` field of `GeneratedFileRetrieveResponse`, the Claude Compliance API's metadata object for a file the assistant created via tool use, is a string holding the generated-file ID. The API documentation describes this ID as opaque and illustrates its form with the example `claude_gen_file_abc123`. The field's type does not include null.

```
id: string
```